After privately reporting a bug in one official Model Context Protocol (MCP) SDK, Jonas realized that the same flaw probably exists in other official SDKs. He wondered who would make sure those were fixed too, and where a CVE identifier would come from.

The MCP maintainers who receive a vulnerability report take on that coordination. They coordinate the fix and the advisory across every affected SDK so that the advisories are released together. When the root cause lies in the MCP specification, they raise it with the specification maintainers. CVEs, the public identifiers for vulnerabilities, are assigned through GitHub's CNA (CVE Numbering Authority). Jonas can add his suspicion about the other SDKs to his private advisory, keeping it out of public issues, discussions and pull requests.